**Q: Honestly, I'm short on time. Does it matter if I give vague answers in the regulatory-legal plugin's setup interview?**

It matters, because every digest, diff and gap report from Anthropic's regulatory-legal plugin (claude-for-legal repository) reads from the configuration that `/regulatory-legal:cold-start-interview` writes.

The skill's own account is that a generic configuration gives generic output. You get a default watchlist, a default materiality threshold (the bar for what is worth surfacing), and "a digest that treats every agency speech like an enforcement action." Naming the regulators you really follow and saying what "material" means for you is, in the skill's words, the difference between "a regulatory AI tool" and "a tool that sends signal instead of noise." It says more specific answers make the digests quieter and more useful.